Claude Opus 4.1 is the only starting model with these two steps in a Messages API migration to Claude Opus 5.6. One is to update the text editor tool, which applies if you use an earlier version of it. The other is to handle the `model_context_window_exceeded` stop reason, which you can check for in Python like this:

```python
response = client.messages.create(...)

if response.stop_reason == "model_context_window_exceeded":
    # Handle this stop reason
    pass
```